Day AI's Connector for Claude comes with three tools that concern the schema and properties of the CRM (customer relationship management system). They are `read_crm_schema`, `update_property_definition` and `create_custom_property`. These names appear among the 24 tools in the Day AI listing in the Claude marketplace, which describes Day AI as an AI-Native CRM and the Connector as a way to give Claude direct access to richly-structured customer data.